**Q: My company already has a commitment with Anthropic. If we link billing in Cosmos by Harness, can it go toward the Claude usage there? And does it cover everything?**

It can go toward the Claude usage, but it does not cover everything. Linked billing, which is in beta, has Anthropic bill you for Claude usage in Cosmos by Harness once you link a Claude Platform organization that Anthropic bills directly. For that usage you can use an existing Anthropic commitment or pay as you go. Two limits apply: some credits can't be used, and any subscription that Cosmos by Harness charges is billed separately.